Casing flips between reading and writing sub-transaction types in TRES Finance. The mutation for rollup rules (rules that consolidate repetitive sub-transactions) uses an UPPERCASE enum, `subtxType`, whereas a query filter expects lowercase values like `"gas"` and `"reward"`. A breakdown by type is also available with `groupBy: ["type"]`. According to tres-rollup-rules, a skill in the TRES Finance plugin for Claude Code, the lowercase form goes in the FinancialAction filters of `subTransaction`, which are `type: String` and `type_In: [String]`.